"Deploying Claude Enterprise with confidence", a Claude Academy course, is divided into seven parts. In order, they are:

1. The plan
2. Structure & Identity
3. Access
4. Governance
5. Spend
6. Visibility
7. Your rollout

The plan opens the course and Your rollout closes it, with the other five parts placed between them.